**How a registered OIDC provider is represented**

When an organization has registered an external OIDC identity provider, the Claude API represents that registration as an object that can be fetched by ID. Calling Get Federation Issuer (`GET /v1/organizations/federation_issuers/{federation_issuer_id}`) with an `org:admin` OAuth access token, rather than an Admin API key, which the endpoint refuses, brings the record back. The type of the returned object is `FederationIssuer`.